**My Go tool loop sometimes gets a response with stop reason `pause_turn`. Should I add a user message saying "continue"?**

No new user message is needed. In the Anthropic Go SDK, `anthropic.StopReasonPauseTurn` means that a server-side tool (one executed on the server, such as web search or code execution) hit its iteration limit. To carry on, a manual loop appends the paused assistant response to the history and sends the request to the Claude Messages API again:

```go
messages = append(messages, resp.ToParam())
if resp.StopReason == anthropic.StopReasonPauseTurn {
    continue // next pass re-sends messages
}
```

Add a cap on consecutive resumes, such as 5, and if a response has a container, include its ID on every later request. The beta Go tool runner resumes `pause_turn` by itself.